**`hooks/hooks.json` and `.mcp.json` in a Claude Code plugin**

A Claude Code plugin's `hooks/hooks.json` is where its author should ship hooks, and the plugin's `.mcp.json` is where MCP servers belong. Authors use these files because plugin subagents (subagents that come from an installed plugin) ignore the `hooks` and `mcpServers` frontmatter fields. The scope differs from frontmatter: hooks and MCP servers declared in these two files apply whenever the plugin is enabled, not only inside the subagent.